An operations manager at a logistics firm has heard colleagues mention an Anthropic tool for making decks and one-pagers. She wants one introduction that she can watch between meetings, and she wants it to cover the tool from the decision to use it through to a finished file.

Anthropic's webinar "Getting Started with Claude Design" fits that request. It is available on demand, so she isn't tied to a live time slot. The session has three parts. The first is when to use Claude Design. The second is how to import a company's design system, the setup step that keeps outputs on brand. The third is how to go from a brief to a final export. The featured speakers are Dan Gearhardt, VP of Transformation at SimpliSafe, and Katie Hill, who works in product marketing at Anthropic.